# Where each kind of content goes in an Agent Skill

To package instructions for an agent under the Agent Skills format, you create a folder and put the metadata and instructions in a file named `SKILL.md`. That file alone is enough to meet the minimum structure. If the skill also ships runnable code, the conventional home for it is `scripts/`. Documentation belongs in `references/`, while templates and other resources go in `assets/`. None of these three folders is required, and the format does not limit you to them: extra files and folders of your own are permitted. The folder as a whole is what Agent Skills calls a skill.